# Decision guide: which procedure changes your Claude Enterprise MCP tunnel?

The way to edit a running MCP tunnel in Claude Enterprise depends on the tool that deploys it. Find your tool below. Commands show the default name `mcp-tunnel`.

**Argo CD.** The values live in the Application. Edit them there, start a manual sync, and watch the rollout. When the change is a new release, set the chart only after the upgrade's checks pass, and pick the method by Argo CD version:

| Argo CD version | How to set the chart |
|---|---|
| 3.1 or later | Put the chart's digest in `targetRevision` |
| Earlier | Copy the verified chart to a registry that you control and that has immutable tags, then set its exact version |

**`kubectl apply` or Kustomize.** Edit `values.yaml`, render the verified chart from the directory that holds that file, and deploy the output with the last command or with Kustomize:

```bash
helm template mcp-tunnel \
  oci://us-docker.pkg.dev/anthropic-public-registry/charts/tunnel:<chart-version>@<chart-digest> \
  -n mcp-tunnel \
  -f values.yaml > rendered.yaml
kubectl apply -f rendered.yaml
```

**Docker Compose.** Edit the files in `config/`, then create the proxy container (`mcp-proxy`) and the tunnel client container (`tunnel-client`) again as a pair. Restarting only the proxy can cut open calls.

```bash
docker compose stop tunnel-client &&
  docker compose up -d --force-recreate mcp-proxy tunnel-client &&
  sleep 5 && docker compose logs mcp-proxy
```

**A task with no instructions for your tool.** Installs run by Argo CD, `kubectl apply`, or Kustomize fall back to the Helm instructions in that case.